**Restoring an older threat model: the compliance record**

When an older version of a knowledge document in a Claude Security scan project, for example its threat model, is written back as the newest version, the Claude Compliance API activity feed (`GET /v1/compliance/activities`) logs it under a type of its own. The entry names the `actor`, the restored document in `memory_id`, the earlier version in `restored_from_memory_version_id`, and the location in `scan_project_id` and `workspace_id`. Its object name is `ClaudeSecurityKnowledgeDocumentVersionRestored`, and the type to look for is `claude_security_knowledge_document_version_restored`.